Forty near-identical runs of a bakery chain's ordering assistant show up each morning, and the developer maintains a side spreadsheet matching opaque IDs to store names. Claude Managed Agents lets each session carry that information itself through two optional creation parameters. `title` is a human-readable string that appears in logs and dashboards, and `metadata` is an object of user-provided key-value pairs, limited to 8 keys on a session.

```ts
// TypeScript SDK
const session = await client.beta.sessions.create({
  agent: agent.id,
  environment_id: environmentId,
  title: "Morning order - Harbor Street store",
  metadata: { store: "harbor-street", shift: "morning" },
});
```

The title suits a person scanning a list, while the metadata keys are the developer's own choice. Both fields come back on the session object, and both can be changed later with a session update.